**Referring to a TestDino manual run as `RUN-12`**

When a user says "mark TC-156 as passed in RUN-12", the run is named by a counter-style ID and not by its internal identifier. TestDino's manual-run tools take that form directly, and they take the run's internal ID as well. Either value can go into the same parameter, which the TestDino plugin's `testdino-manual-runs` skill documents under the name `runId`.